The logs of a plant nursery's care-advice chatbot filled with one line the morning its model ID changed from Claude Sonnet 5 to `claude-opus-5-6`:

```text
tool_choice: type "tool" and "any" are not supported for this model.
```

The chatbot had always required a species lookup before answering. That message is the 400 error that Claude Opus 5.6 returns when a Messages API request forces a tool call, meaning that `tool_choice` has type `tool` or `any`. It is a breaking change for code that comes from Claude Opus 5, Claude Opus 4.8, 4.7, 4.6, 4.5 or 4.1, or Claude Sonnet 5.

The fix for the nursery is `tool_choice` type `auto` with strict tool use or structured outputs, plus a prompt that says when to look up the species. Its code also has to accept replies in which the model made no tool call.